In the timeline view for a greenhouse-monitoring service, a step called "daily_plant_report" appears on one row, while the Claude call made during that step floats separately at the top level. The developer expected one to sit inside the other.

What the TypeScript service is missing is an OpenTelemetry context manager. A span is a timed record of one operation, and the context manager is the piece that lets spans from the Anthropic TypeScript SDK nest under the application's own spans. It is registered globally, in addition to the tracer provider.

```typescript
import { context } from "@opentelemetry/api";
import { AsyncLocalStorageContextManager } from "@opentelemetry/context-async-hooks";

context.setGlobalContextManager(new AsyncLocalStorageContextManager());
```

`AsyncLocalStorageContextManager` is imported from `@opentelemetry/context-async-hooks`, and `context` from `@opentelemetry/api`. With this in place, an SDK call made from inside the "daily_plant_report" span can appear as its child.